The Grasp plugin for Claude includes six listed skills. They are company-lookup, competitive-mapping, creating-tables, finding-contacts, monitoring and screening-and-shortlisting. Each one comes with a description of when it is used, and together they make up the "What's included" part of the plugin's entry in the Claude marketplace, where Grasp is presented as a set of deal-work workflows.